**Reading the deadline report in the legal-clinic plugin**

The legal-clinic plugin, in Anthropic's GitHub repository anthropics/claude-for-legal, serves law school clinics where students work under supervising attorneys. Its `/deadlines` skill keeps a ledger of case deadlines in `~/.claude/plugins/config/claude-for-legal/legal-clinic/deadlines.yaml`. The default mode is `--report`, which reads that file and produces a rollup across all cases.

Three counts open the report: active deadlines, overdue deadlines, and deadlines due this week, meaning the next 7 days. The template begins like this:

```markdown
# Deadline Report — [today]

**Active deadlines:** [N]
**Overdue:** [N] ⚠️
**Due this week (next 7 days):** [N]
```

Below the counts, deadlines are sorted into five urgency groups. Overdue items come first, flagged for immediate attention, with a column for days overdue. They are followed by items due today or in the next 3 days, items due in 4-7 days, and items due in 8-14 days. Anything beyond 14 days appears only as a count, and `/deadlines --report --horizon=30` expands it into details.

The overdue group does not clear with time. A deadline that passes its due date without being marked complete moves to `status: overdue`, and it stays in every report until someone explicitly resolves it. Overdue deadlines never close automatically.

The remainder of the report looks at the same ledger from other angles. One table shows workload distribution by owner student, the student responsible for each deadline, with columns for overdue, next 7 days, next 14 days and total active. The same table is then repeated, grouped by practice area. A final list covers unassigned deadlines and flags any active deadline that has no `owner_student`.